**After a DNS move, failures appear but checks keep being attempted**

A weather-data company moved its prompt-screening server, and the hostname now resolves to a private address. The developer sees errors piling up, yet the automatic cutoff hasn't fired.

Claude Enterprise Inference hooks request allow or deny verdicts from an AI security server, and a circuit breaker stops enforcement after sustained failures attributable to that server. Three errors don't count toward it:

- `DlpWebhookTransportError` (`webhook_error`): the connection failed or dropped. Causes include an unresolved hostname, a hostname resolving to a private address, a refused or reset connection, a failed TLS handshake, or a network problem on Anthropic's side.
- `DlpWebhookBlockedError` (`webhook_error`): the URL isn't `https://` on port 443 or can't be parsed, so nothing was sent.
- `DlpWebhookRelayError` (`relay_error`): Anthropic's systems failed, usually without contacting the server.

His case is the first, and the endpoint needs a publicly routable host.